The performance-report skill, in the marketing plugin of Anthropic's knowledge-work-plugins repository, says what each paid advertising metric tells you. Click-through rate (CTR) reflects the relevance of ad creative and targeting. Conversion rate reflects how effective the landing page and offer are. Cost per mille (CPM), the cost per 1,000 impressions, reflects awareness cost efficiency. Cost per acquisition (CPA) reflects full-funnel cost efficiency.